`vertex.WithGoogleAuth()` in Go and `VertexBackend` in Java are language-specific ways to create the SDK client for Claude Models on Google Cloud (Google managed), the client otherwise created with `AnthropicVertex`. Six languages use their own names:

| Language | Name |
|---|---|
| C# | `AnthropicVertexClient` |
| Go | `vertex.WithGoogleAuth()` |
| Java | `VertexBackend` |
| PHP | `Anthropic\Vertex\Client` |
| Ruby | `Anthropic::VertexClient` |
| Rust | `vertex::Client` |

The latest version of this client accepts a user profile ID, which attributes a request to an end customer.